Microsoft Foundry (hosted on Azure) supports Resumable Messages on fewer models than any of the three AWS options. For this Messages API beta, which lets Claude continue a long response in a later request, Amazon Bedrock lists ten models, while Amazon Bedrock (bedrock-runtime) and Claude Platform on AWS each list eleven. The Azure-hosted list stops at seven: Claude Opus 5.5, Claude Opus 5, Claude Opus 4.8, Claude Sonnet 5.6, Claude Sonnet 5.5, Claude Sonnet 5 and Claude Haiku 5.5.